**Q: Computer use sandbox checklist? Planning one long-lived container with the agent script and API key inside.**

Change both parts of that plan. For computer use through the Messages API, set up the desktop this way:

- Give each session its own dedicated container.
- Put no credentials in the container, and mount no directories from the host.
- Let the container reach only the network hosts that the task uses.

Your program, meaning the script that calls the Messages API, stays outside the container, and so does your API key. The isolation matters because Claude acts on whatever is on the screen, and text in a web page or an image can override your instructions or lead Claude into mistakes.